Eligibility, a request and Anthropic's approval all stand between a Claude in Microsoft Foundry customer and the first of two data handling arrangements, Legacy zero data retention (Legacy ZDR). The second arrangement is also obtained by request. It is meant for organizations handling protected health information (PHI), with Claude in Microsoft Foundry an eligible service provided that you meet the requirements. Its name is HIPAA readiness.